In the portfolio-rebalance-review skill of Anthropic's Claude for Financial Advisors plugin, "you choose" does not count as the advisor naming a proxy for a position the security search couldn't resolve. Deciding which security stands in for another is a selection judgment the skill doesn't make, and the proxy sets the base for every drift, risk and concentration figure. Claude is to hand the choice back with the search results, what each candidate is, and a reminder that exclusion needs no pick. The position stays unresolved until the advisor names a security or excludes it.